A trip planning chatbot written in PHP saves each conversation to a database and replays it to Claude Opus 5.6 on the next turn, reasoning included. Its storage layer trims and truncates strings, and the developer notices a long, unreadable value attached to each piece of reasoning. She wonders whether she can shorten it.

She should leave it untouched. In the Anthropic PHP SDK, each `ThinkingBlock`, the content block that holds Claude's extended thinking, has a `signature` property. It is an opaque string, meaning the application has nothing to interpret in it. When thinking blocks are passed back in a multi-turn conversation, the signature must be preserved verbatim.

```php
use Anthropic\Messages\ThinkingBlock;

foreach ($message->content as $block) {
    if ($block instanceof ThinkingBlock) {
        $signature = $block->signature; // store exactly as received
    }
}
```

Her storage code therefore needs to bypass its cleanup step for this value.